Phrases such as "call history", "call handling", "call element" and "phone crm integration" belong to Zoom Phone work, as do the URI scheme names "zoomphonecall" and "zoomphonesms" and the terms "zoom phone", "zoom phone api", "zoom phone webhook" and "phone smart embed". All ten appear under `triggers` for one skill in the partner-built Zoom plugin in Anthropic's knowledge-work-plugins repository: `build-zoom-phone-integration`.